**I figured my Claude support bot could describe our insurance products without my supplying anything. Do I really need to feed it our coverage details?**

Yes. Anthropic's customer support guide for Claude Platform notes that giving product information, such as electric vehicle coverage in its car insurance example, requires Claude to have the necessary information in its context, meaning the material available to it while it responds. Plan for how your coverage details get there.

This might imply that a RAG integration is necessary. RAG stands for retrieval-augmented generation, an approach that retrieves relevant material and supplies it to the model. The firm requirement is having the information in context, and RAG is a possible need, not a certain one.